An in-house team that wants its written AI policy to match real practice can check it on a weekly cycle or at the moment a new practice is proposed. The weekly check sweeps saved AI impact assessments, triage results and vendor reviews for drift between policy and practice, while the on-demand check takes a description of the planned practice. Both are provided by policy-monitor, a skill in the ai-governance-legal plugin of Anthropic's claude-for-legal repository on GitHub.